**A manual upgrade that keeps undoing itself**

A team administrator moved an analyst to a higher access level by hand, and it soon reverted. A similar change for another colleague has stuck.

Both people belong to groups with group mappings, which assign a seat tier or role from a directory group in Claude for Government. Release 2026.11.02.1 updated directory sync so that a seat tier or role set by an admin against a mapping usually returns to the mapped value sooner. A primary owner role is the exception.

Seat availability can explain the second case. If the mapped seat tier has no free seat, the member stays on the tier an admin set, and a member waiting for a seat can take the seat they left. For a lasting change, the administrator should make the mapped value match the tier she wants.